A security reviewer auditing Claude Code wants a bounded list of what the organization-protection plugin can do to an event, so she knows what to look for in its code.

For the sec-default mod the list is short. Outside a stop (the state in which a mod the organization requires has stopped running), it has three moves and nothing else. The user tier is where a person's installed plugins sit, above the organization's append tier.

1. Continue past the user tier:
```ts
next.to(e, "append")
```
2. Refuse a user-tier caller or module by name: a `deny` when `next.origin.tier` is `user`, or `{ refuse }` when a module's pinned `e.tier` is `user`.
3. Pass the event on:
```ts
next(e)
```

Here `e` and `next` are the event and the continuation that a hook function `($, e, next)` receives.